**`cma.anthropic.com/sandbox-node` across EKS and AKS**

`cma.anthropic.com/sandbox-node` is the key that both Amazon EKS and Azure Kubernetes Service (AKS) put on sandbox nodes for self-hosted Claude Managed Agents, as the label `cma.anthropic.com/sandbox-node=true` and the taint `cma.anthropic.com/sandbox-node=true:NoSchedule`. The nodes themselves differ. EKS uses a node group where gVisor's `runsc` is registered as a containerd handler named `runsc`, and the chart registers the `gvisor` RuntimeClass against it. AKS uses a node pool with Pod Sandboxing; test the chart there before agents do real work.